**Runbook: a maintenance window for a Claude Enterprise MCP tunnel**

Scope: a window in which the team upgrades the tunnel stack and also replaces its CA (certificate authority). The stack consists of `tunnel-client` (the tunnel client), `setup` (the setup component) and `mcp-proxy` (the stack's proxy). Maintenance uses destinations that everyday traffic doesn't, so confirm each one before the window opens.

1. **Verification path.** cosign verifies the stack before an install or upgrade. The machine running it needs outbound 443 TCP to both `us-docker.pkg.dev` and `tuf-repo-cdn.sigstore.dev`.
2. **Registry path.** Helm, the cluster nodes and Docker connect on 443 TCP during install and upgrade. Their destination is `us-docker.pkg.dev`, or your own registry mirror if you run one.
3. **Setup path.** `setup` contacts `api.anthropic.com` on 443 TCP every time it runs with a setup token, and a CA replacement counts as such a run. If someone removed this rule after the first deployment, restore it.
4. **Allowlist.** If your organization has a Claude IP allowlist, it applies to setup tokens as well as connect tokens. Anthropic checks the address when setup runs and again whenever a tunnel client connects. Setup fails with 403 when the address is missing. Ask an Owner or Primary Owner ahead of time to add the egress address (the address that outbound traffic leaves from) of each cluster, host or forward proxy.
5. **Runtime paths.** Leave these in place. `tunnel-client` holds long-lived connections on 443 TCP to `elm.relay.anthropic.com` and `maple.relay.anthropic.com`, and `mcp-proxy` reaches your MCP servers on the ports and protocols that your routes configure.